**My trust policy grants `sts:AssumeRole` to Anthropic's service. That's all a scheduled Claude agent's role needs on AWS, isn't it?**

That covers only part of it. On Claude Platform on AWS, each run of a Claude Managed Agents scheduled deployment (beta) creates its session as an IAM role, and that role needs two sets of grants.

The trust policy must allow the `aws-external-anthropic.amazonaws.com` service principal to call both `sts:AssumeRole` and `sts:SetSourceIdentity`, so add the second action.

Separately, the role's own permissions must allow three actions:

- `aws-external-anthropic:CreateSession`
- `sts:GetWebIdentityToken`
- `sts:TagGetWebIdentityToken`